**`max_uses` in Claude's web search tool**

The `max_uses` field belongs to the schema that enables Claude's built-in web search tool, and it limits how many searches Claude can perform. The limit matters because one question does not always mean one search: Claude might run follow-up searches based on what its first results show. Setting `max_uses` prevents excessive API calls. This Python schema from the Claude Academy course "Claude with Google Cloud's Vertex AI" allows five searches:

```python
web_search_schema = {
    "type": "web_search_20250305",
    "name": "web_search",
    "max_uses": 5
}
```